A career-coaching service is shortlisting models. Sessions run for many turns, and the team wants Claude's reasoning from early in a session to remain in view later without extra setup.

On the Claude API, these models keep thinking blocks from all earlier turns by default when the application sends them back:

- Claude Opus 4.5, 4.6, 4.7, 4.8, 5, 5.5 and 5.6
- Claude Sonnet 4.6, 5, 5.5 and 5.6
- Claude Haiku 5.5
- Claude Fable 5, 5.1 and 5.2
- Claude Mythos 5, 5.1 and 5.2, and Claude Mythos Preview

Claude Haiku 4.5 isn't among them, as it keeps only the turn in progress. On the listed models, kept thinking uses the context window and is billed as input, and a block can still be dropped after a model switch or an edit to the history.